**We're porting a Claude extraction service from TypeScript to C#, Go and Java. Does each SDK return a ready-made object when structured outputs use a raw JSON schema?**

Expect one extra step. Structured outputs make Claude's response follow a JSON schema sent with the request. Anthropic's TypeScript example calls `client.messages.parse()` and reads the decoded object from `response.parsed_output`. The raw-schema examples for the other three languages work differently. They make an ordinary Messages create call with the schema attached, locate the text content block in the response, and decode its text as JSON in application code:

- C#: `JsonSerializer.Deserialize<JsonElement>(textBlock.Text)`
- Go: `json.Unmarshal([]byte(variant.Text), &contact)`
- Java: `new ObjectMapper().readTree(json)`, using Jackson

Each port therefore needs a few lines for finding the block and parsing it.